During rolling updates, site reliability engineer Farah watches her Claude Code self-hosted runners drain with `--drain-wait-sec`. A runner sometimes treats a session as busy for a few seconds after its turn has visibly ended. She tried zeroing the related variable, and the pause stayed.

That pause is governed by `SELF_HOSTED_RUNNER_POST_TURN_SETTLE_MS`. After a turn finishes, the session's process reports the turn's end to Anthropic, and the runner counts the session as busy for the drain in the meantime. The variable caps that time at `7000` milliseconds by default. Zero did nothing because `0` or an unusable value falls back to the default, so the hold can't be turned off. Farah can choose another cap in the runner's environment:

```bash
export SELF_HOSTED_RUNNER_POST_TURN_SETTLE_MS=5000
```

It requires Claude Code v2.1.275 or later, in self-hosted environments, a public beta on Team and Enterprise plans.